A person who already admires the look of an existing app does not need to put that style into words when asking Claude to build a custom tool. Showing the style supplies Claude with more material than a from-scratch description of the aesthetic does. The method is to take a screenshot of the admired app, upload it to the Claude conversation, and add a line such as "Make it feel like this".